**Questions and answers on the Terraform plugin for Claude**

*Does the Claude plugin marketplace carry anything for Infrastructure as Code work?*

Yes. The marketplace on claude.com lists a plugin named Terraform, and its description names Infrastructure as Code development as the area that it serves. Infrastructure as Code, abbreviated IaC, is the practice of describing infrastructure in code.

*Which component does the plugin's description talk about?*

It talks about the Terraform MCP Server, where MCP is short for Model Context Protocol. The plugin's title is the shorter name, Terraform.

*What does the Terraform MCP Server connect to?*

According to the listing, it connects to the Terraform ecosystem. The listing's phrase for this is "seamless integration with Terraform ecosystem".

*What is the integration said to make possible?*

The listing says that it enables "advanced automation and interaction capabilities" for people doing IaC development. Automation and interaction are the two kinds of capability that it names, and "advanced" is the listing's own word for them.

*Where can the plugin be found, and how often has it been installed?*

The Terraform plugin's page is https://claude.com/marketplace/plugins/terraform. The figure shown there for installs was 10,280.